**Q: How does an MCP client signal that it supports roots? Once per connection?**

On every request. In Model Context Protocol (MCP) version `2026-07-28`, a client that supports Roots (the feature for exposing relevant filesystem directories and files to servers) MUST declare the `roots` capability in `_meta.io.modelcontextprotocol/clientCapabilities` on each request it sends:

```json
{
  "_meta": {
    "io.modelcontextprotocol/clientCapabilities": {
      "roots": {}
    }
  }
}
```

The value shown for `roots` is an empty object. Servers SHOULD check for this capability before using roots. Roots is deprecated as of `2026-07-28`, so this declaration mainly concerns existing clients; new implementations SHOULD NOT adopt the feature.